Deleting records in bulk, rather than one at a time, is possible for six kinds of data on the ADITUS Evo event platform. Events and exhibitors are served by `delete_events_bulk` and `delete_exhibitors_bulk`, articles and their groups by `delete_articles_bulk` and `delete_article_groups_bulk`, selections by `delete_selections_bulk`, and ticket badge layouts by `delete_ticket_badge_layouts_bulk`. These tools come with ADITUS Evo, an MCP connector for AI assistants that is listed in the Claude marketplace.